Two scripts at a ski resort group, one reporting who spends most on Claude Enterprise and one changing individual caps, are being merged into a single job. The developer wonders whether it will have to juggle two credentials.

One Enterprise Admin API key is enough, provided it holds the scopes of every API the job calls. The cost endpoint of the Usage and Cost Analytics API requires `read:analytics`, on top of the Spend Limits API scopes: `read:spend_limits` for `GET` endpoints and `write:spend_limits` for `POST` and `DELETE` endpoints. A job that pulls costs, reads caps and raises them needs all three.

The organization's primary owner creates the key in claude.ai and selects its scopes at creation, so the developer should send the full list with the request. The Spend Limits API serves Claude Enterprise organizations only, not Claude Platform (Claude Console) organizations.